**Q: I use `uv` for everything. How does the tau2-bench install change?**

Clone `sierra-research/tau2-bench` as usual, then run `uv sync` in place of creating a venv and running `pip install -e .`. The τ-bench setup guide for Anthropic's Picking the Right Model workshop says to stay in `uv` for everything after that. Add dependencies with `uv add <package>` rather than bare `pip install`, because the addition persists in the lockfile and survives `uv sync`. Execute with `uv run tau2 ...` or `uv run python ...` rather than bare `python` or `tau2`. To confirm that a dependency is reachable, test it through the entrypoint you will actually use, with `X` standing for the module:

```bash
uv run python -c "import X"
```